**`@`, `@file://`, `@data://`: three ways to reference a file in `ant`**

`@file://` and `@data://` are explicit variants of the plain `@` file reference in Anthropic's `ant` CLI, usable in stdin bodies and structured flag values. With a plain `@`, as in `"@./scan.pdf"`, the CLI base64-encodes a binary file automatically. `@file://` forces the contents to be inlined as text. `@data://` forces base64. The prefixes are for cases where the encoding sent to the Claude API should be stated rather than chosen by the CLI.